**I've passed `inference_geo` as a top-level parameter on the Messages API. Same placement when I create an agent in Claude Managed Agents?**

The placement is different. `inference_geo`, the setting that selects the geography serving model requests, is a top-level request parameter on the Messages API. In Managed Agents it is always nested inside the `model` object and is never top-level.

An agent definition looks like this:

```json
{
  "name": "Support agent",
  "model": {"id": "claude-opus-5-6", "inference_geo": "us"}
}
```

The agent object is otherwise flat, with `model`, `system` and `tools` as top-level fields, but `inference_geo` isn't one of those. When porting code from the Messages API, turn `model` into an object and move the value into it. A per-session `model` override nests it the same way.